Two founders run a podcast show-notes generator and currently total each studio's Claude usage in a spreadsheet before invoicing it. They would prefer that studios pay for that usage directly, and their first idea was to try the new setup on their largest studio.

Linked billing, part of the Claude Platform OAuth beta, fits their goal: a customer approves the app, and the customer's Claude organization pays for the usage at its own rates. Anthropic's guide, "Link and bill a customer," begins with a test customer, so the founders should link one and bill requests to it before involving the studio. The guide is at https://platform.claude.com/docs/en/manage-claude/oauth-apps/linked-billing/link-and-bill-a-customer.

On the Claude API, only requests that send `billing_policy` need the beta header `user-profiles-billing-2026-10-01`. Removing the test user who approved from the app's **Test users** list ends that connection without an email. The beta can change and might not be suitable for production use.